On a desktop with applications able to send, pay or delete, clicks need human approval just as typing does. The reason lies in what the approval step can observe: a tool name such as `left_click` and an input such as `{"coordinate": [640, 360]}`, with no view of the effect that click has on the screen. In the Anthropic Python SDK's computer toolset (`computer_toolset_20260801`, beta), that approval step is the `confirm` callback, which should ask a person about clicks on such desktops.